**Where does a self-hosted Claude Managed Agents server keep vault credentials? I assumed an external secret manager was mandatory.**

It is optional. With no secret manager configured, vault credentials stay in the database. To have a secret manager hold them, set `secret_store.type` (environment variable `CMA_SECRET_STORE__TYPE`), which has no default. It accepts four values:

- `aws_secrets_manager`
- `gcp_secret_manager`
- `azure_key_vault`
- `hashicorp_vault`

Choosing a type also requires `secret_store.prefix`, the start of each secret's name, plus the settings specific to that store. An AWS example for the server's YAML settings file, with placeholder values:

```yaml
secret_store:
  type: aws_secrets_manager
  prefix: cma/
  region: us-east-1
```